The quote-grounding prompt pattern for Claude wraps a document in XML tags and splits the work into two numbered steps, extraction and then analysis. This example audits a privacy policy, with `{{POLICY}}` standing for the policy text:

```text
As our Data Protection Officer, review this updated privacy policy for GDPR and CCPA compliance.
<policy>
{{POLICY}}
</policy>

1. Extract exact quotes from the policy that are most relevant to GDPR and CCPA compliance. If you can't find relevant quotes, state "No relevant quotes found."

2. Use the quotes to analyze the compliance of these policy sections, referencing the quotes by number. Only base your analysis on the extracted quotes.
```

The pattern reduces hallucinations, meaning incorrect or context-inconsistent output.